"Can you just pull balances for my Ethereum treasury wallets?" A treasurer who needs current numbers for two accounts, and knows them only by their labels, might ask exactly that. The second illustrative example in the `tres-data-collection-commit` skill of the TRES Finance plugin begins with this request. After the user chooses balances only and names Treasury Hot and Treasury Cold, Claude queries `internalAccount` to resolve the two wallets by name. The confirmation summary lists each with its address and chain:

```
Mode:    Balances only
Wallets: 2 selected
         - Treasury Hot (0x1887...3Cdd, ETHEREUM)
         - Treasury Cold (0x89Ba...92a8, ETHEREUM)
```

Once the user replies "Go.", Claude starts the Commit, Tres Finance's on-chain data collection:

```
triggerCommit(balancesOnly: true, internalAccountIds: [...])
```

The array holds wallet IDs. When a name cannot be resolved, the skill says to ask for clarification and never send unresolved names to the mutation.